Leila, an office manager, is writing purchase-approval rules for colleagues who use Claude Desktop on third-party (3P) and Claude Code. The rules go in a custom skill's `SKILL.md`, the instruction file Claude loads when a task matches, and they mention a spending threshold. Both products can mistake the `$5` in `$5,000` for an argument placeholder and swap in a word someone types after selecting the skill with `/`.

Two forms are safe below the frontmatter, the YAML block holding `name` and `description`:

```markdown
Purchases over \$5,000 need a director's approval.
Purchases over USD 5,000 need a director's approval.
```

The first puts a backslash before the dollar sign, and both products remove it. The second drops the dollar sign, and Claude's output can then say USD too. If Leila chooses the backslash, she must keep it out of the `description` field.